**Q: I'm new to the AI Governance plugin in Anthropic's claude-for-legal repository. When I give the reg-gap-analysis skill a new AI law, how does it break the law down before comparing it with what we do?**

That happens in Step 2 of the skill's workflow, "Extract requirements." Claude reads the regulation, guidance or summary and lists every substantive requirement in a table with four columns: a number, the requirement itself, its citation, and a category.

```markdown
| # | Requirement | Citation | Category |
|---|---|---|---|
| 1 | [requirement] | [section] | [see categories below] |
```

The category comes from a fixed set of eight, such as transparency or human oversight. Each numbered row then becomes one item that Step 3 compares against the company's current practice.